**Terraform created my agent and environment. What do I take from it for a session?**

*The apply went fine, but I'm not sure which values a Claude Managed Agents session needs or how to get them out of Terraform.*

A session needs two IDs: the agent's and the environment's. Both resources in the Anthropic Terraform provider (beta) have an `id` attribute, and output blocks expose them. Suppose your configuration has an `anthropic_beta_agent` labeled `assistant` and an `anthropic_beta_environment` labeled `sandbox`. Add these blocks to `main.tf`:

```hcl
output "agent_id" {
  value = anthropic_beta_agent.assistant.id
}

output "environment_id" {
  value = anthropic_beta_environment.sandbox.id
}
```

The agent ID identifies the bundle of model, system prompt and tools. The environment ID identifies the place where those tools run.